**A teammate told me every Zoom Phone integration must have an account ID configured. Is that true?**

No, your teammate is overstating it. The Zoom Phone environment variable reference in the partner-built Zoom plugin for Claude lists `ZOOM_ACCOUNT_ID` as optional, and ties it to server-to-server (S2S) patterns. Its purpose is account-level service integrations. If you are building that kind of integration, get the value from the Server-to-Server OAuth app credentials in Zoom Marketplace. The keys that the reference marks as required are different ones: `ZOOM_CLIENT_ID` and `ZOOM_CLIENT_SECRET`, plus `ZOOM_REDIRECT_URI` when you use user OAuth.